**Will adding a relevance block make our plugin nag everyone?**

I'm a bit wary here. If I put `relevance` on a plugin in our Claude Code marketplace, does it jump to the top for every developer, even the ones working on unrelated stuff?

It doesn't. The `relevance` block in `marketplace.json` defines signals, which are patterns tested against the user's current session. As long as none of them match, Claude Code leaves the plugin in its normal position in the `/plugin` Discover list and never shows it as a spinner tip. The pin and the tip appear only when a signal matches and the plugin isn't already installed.